**Carrying on without a thread after an unsupported request**

Two errors on Claude API message threads (beta) are passed by the SDK thread helper to your application: `thread_fingerprint_mismatch` and `thread_unsupported_request`. For the second one, you can have the helper drop `thread` and keep going. Choose the value `continue_unthreaded` at creation time, written `CONTINUE_UNTHREADED` in Java, `ContinueUnthreaded` in C#, `:continue_unthreaded` in Ruby and `BetaMessageThreadUnsupportedRequestBehaviorContinueUnthreaded` in Go. The option that takes this value is `unsupported_request_behavior`. Its spelling is `UnsupportedRequestBehavior` in Go and C#, and `unsupportedRequestBehavior` in TypeScript, Java and PHP.